Amara coordinates sales support at a translation agency. A colleague started a prospect search in Claude, and she wants to know which tools cover the housekeeping: the account, the progress of jobs, the layout of results and how to get the file.

The Enrichley plugin for Claude, which finds, enriches and validates B2B (business-to-business) leads, includes account, job and reference tools alongside its search features:

```
# account and context
enrichley_get_account_status
enrichley_get_business_context

# jobs
enrichley_list_jobs
enrichley_get_job_status
enrichley_get_job_metadata

# reference
enrichley_get_result_schema
enrichley_get_download_instructions
enrichley_get_usage_guide
```

Amara works with the plugin in plain language inside Claude. Using it requires an Enrichley account with an active subscription, and completed prospect lists are downloaded from Enrichley.